A museum's digital team is moving all upkeep of Claude's Slack toolsets into one Python pipeline and intends to write in its runbook that nobody edits them by hand anymore.

The runbook needs an exception. These toolsets are Bundles: named sets of access such as connectors, repositories, plugins, credentials and domains. The Claude Tag API, a beta for Claude Enterprise organizations only, can change parts of a Bundle, including its instructions, GitHub repositories and plugins. Certain Bundles, however, can't be changed through the API, and their contents have to be edited in claude.ai. The [Bundle rules and limits](https://platform.claude.com/docs/en/manage-claude/claude-tag-api/bundle-rules-and-limits) page describes which ones. The team's pipeline should leave those Bundles alone and route their edits to a person. Deleting a Bundle is possible only in claude.ai as well, where organization owners and Claude Tag admins can do it.